**Our Bedrock client always waits for the session to go idle before running a custom tool. Sometimes it hangs. Isn't waiting for idle the correct pattern?**

Not when the event already shows a decision. In Managed Agents on Amazon Bedrock (beta Claude API), the session stream emits `BetaManagedAgentsAgentCustomToolUseEvent` when the agent calls a custom tool. If `evaluated_permission` is present, act as soon as the event arrives, without waiting for `session.status_idle`:

- `allow`: run the tool and send `user.custom_tool_result`.
- `ask`: send `user.tool_confirmation`.
- `deny`: do not run the tool.

The session stays `running` while it has other work, so an idle event for this call can come much later or never. Waiting for idle applies when `evaluated_permission` is absent. The server can also close a call before you answer it, for example at an interrupt.